When Okta insists on an exact match

Sofia supports a game studio that signs in through Okta. She is configuring in-app Workforce Identity sign-in for Claude Desktop on 3P with Google Cloud's Agent Platform (formerly Vertex AI) and sees a mismatch: the return address uses a different port at each login, while her identity provider wants one exact address on file.

The fix is to pin the port. By default the operating system chooses it on each sign-in. For an identity provider that requires an exact registered redirect URI, such as Okta or PingFederate, Sofia sets the `redirectPort` field of the `inferenceVertexWorkforceOidc` key to a fixed port. She then registers the resulting URI exactly. With port 53180, for example, it is:

```
http://127.0.0.1:53180/callback
```

Providers that allow loopback redirects on any port, such as Microsoft Entra ID, need `redirectPort` left unset and `http://127.0.0.1/callback` registered.